Viktor leads a small team whose command-line assistant has long, multi-step instructions for Claude buried in the client code. The person who writes those instructions keeps having to edit the same files as the person who maintains the interface.

The prompt system in MCP (Model Context Protocol) divides these concerns. Prompt logic is defined on the MCP server as reusable sets of user and assistant messages. Execution is handled by the MCP client and Claude: a Python client retrieves a prompt through the session's `get_prompt(prompt_name, args)`, and the returned `messages` are ready to go directly to Claude. This clean separation makes it easy to create sophisticated, multi-step workflows that users trigger with simple commands. In the example CLI from the Claude Academy course on Claude with Google Cloud's Vertex AI, typing a forward slash brings those commands up.